**`Skill <name> requires bash ... but Git Bash was not found`**

This Claude Code error means a skill's frontmatter demands bash on a machine that doesn't have it:

```text
Skill <name> requires bash (`shell: bash` in frontmatter) but Git Bash was not found
```

It fires before the skill's injected shell command runs at all. There are two fixes: install Git for Windows, or change the skill's frontmatter from `shell: bash` to this line:

```yaml
shell: powershell
```